**Cloud scheduled tasks in Claude Code**

Cloud scheduled tasks are the Claude Code feature for automating work in the cloud. Despite the name, a schedule is only one of three ways to set the work off: it can run on a schedule, via API call, or in response to GitHub events. Each task has a detail page with a **Run now** button, which is what you click after fixing a setup script failure that kept one of the task's runs from starting.